**Requirements for downloading the EFS eligibility list**

The request for the newest Enterprise Frontier Safeguards (EFS) eligibility list version can fail with a 404 error or return an empty `data` list. Check that the credential isn't from your internal organization. Also confirm that your organization is approved to offer EFS and has accepted the EFS terms, since the download needs both. Ask your Anthropic account team if the error remains or the list is empty. The 404 is expected if your customers apply to Anthropic directly.